**Blocking the entire user profile for one srt session on Windows**

To keep a single sandboxed session out of the user's profile altogether, Anthropic Sandbox Runtime on Windows (alpha) does not require removing the profile read grant, which is what lets sandboxed commands read listed profile directories. A deny on the home directory in that session's configuration is enough. The block is temporary: a later session that omits it regains read access through the grant. The setting that does this is the `filesystem` option below.

```js
denyRead: ['~']
```